An administrator changes a marketplace's default installation setting and notices that one organization-owned plugin did not move with it. That plugin holds its own organization-wide setting. Removing the setting restores inheritance, future changes to the default included, without touching any group's setting. With the `write:plugins` scope in the Claude Enterprise Plugins API, the request is `DELETE /v1/organizations/plugins/{plugin_id}/installation_settings/organization`, and it turns `organization_installation_preference_inherited` to `true`. Sent for a plugin that inherits the default already, the same request answers `404`.